**Six months away from MCP governance and technical decisions**

Taking no part in governance or technical decisions for 6 months triggers a review at the senior level of the Model Context Protocol (MCP) project. Lead Maintainers conduct it, and a move to emeritus status (recognition without duties or privileges) is a possible outcome. People in the affected role are expected to speak up early if they have less time available. This inactivity rule applies to Core Maintainers.